The research behind a connector recommendation needs somewhere to go, since the reply to a plan request leads with the decision. Per system, that research covers which access tier was chosen, the call that checked each rung (or a "not checked" note with the reason), the options ruled out, the sources and the proposed field mapping. It appears in the reply, beneath the comparison, when no file can be written. Otherwise the `custom-connector` skill of Anthropic's Claude for Manufacturing plugin has Claude save it over the previous run's copy as `connector-output/connection-plan.html`.